**When a result doesn't follow its call on the stream**

Messages and status changes can separate a tool call from its result on a Claude Managed Agents (beta) event stream. This excerpt from one possible order shows only some of the events:

```text
agent.custom_tool_use      E1, deploy
user.message               "While that runs, draft the release note."
agent.message              the draft
user.custom_tool_result    E1
```

Such interleaving is expected when the session has `async_tools` enabled, since the agent carries on during tool calls. To pair the last event with the first, a client compares the call's ID, `E1` in this example, and does not rely on adjacency.